Opening Unix sockets, local ports, or macOS XPC and Mach services to sandboxed commands can be configured in all four Claude Code settings files, which are user, project, local, and managed. The project file `.claude/settings.json` and the local file `.claude/settings.local.json` are subject to limits, however. The four `sandbox.network` keys with this scope are `allowMachLookup`, `allowLocalBinding`, `allowAllUnixSockets`, and `allowUnixSockets`.